**Q: The variable in the plugin marketplaces example is called `ANTHROPIC_API_KEY`, so I assume any key of mine will do?**

No, the key has to be of a particular kind. List Plugin Marketplaces (`GET /v1/organizations/plugin_marketplaces`, a beta Claude Plugins API endpoint for Claude Enterprise organizations only) accepts these credentials:

- an Admin API key with the `read:plugins` scope
- an Admin API key with the `read:org_audit` scope
- a Compliance Access Key with the `read:compliance_org_data` scope, which is accepted only while the Compliance API is enabled

The example call passes the key as a bearer token in the `Authorization` header:

```bash
curl https://api.anthropic.com/v1/organizations/plugin_marketplaces \
    -H 'anthropic-version: 2026-10-21' \
    -H "Authorization: Bearer $ANTHROPIC_API_KEY"
```

Claude Console organizations and organizations with HIPAA readiness enabled have no access to the Plugins API.